**I'm new to this. How do I point a self-hosted Claude Managed Agents server at Amazon Bedrock, and where do I type in my AWS keys?**

Put the provider and an AWS region under `inference:` in the server's settings file:

```yaml
inference:
  provider: bedrock
  region: us-east-1
```

No keys appear in that block. The server signs its calls with whatever the AWS SDK's default credential chain finds on the host. That can be a task role or a pod identity. On a workstation, it can be `AWS_PROFILE` or `AWS_ACCESS_KEY_ID`.

The credential must be visible to the server itself. On Docker Compose, pass the variables and files to the server. On Kubernetes, use workload identity, because the chart passes no AWS variables.